Organizations that reach Claude through AWS, Google Cloud or Microsoft do not have to switch to the first-party Claude API to show users the passages behind an answer. Microsoft Foundry offers the capability. So do Claude Models on Google Cloud (Google managed) and Claude Models on Google Cloud (Anthropic managed), along with Claude Platform on AWS, Amazon Bedrock (bedrock-runtime) and Amazon Bedrock. On each of them the capability is the citations feature, used through the Messages API.